**Q: Writing types for the Claude API's `GET /v1/organizations/rate_limits` response. What's the shape?**

Two top-level fields: `data` and `next_page`. `data` is an array of `OrganizationRateLimit` entries, one per rate-limit group (a model family or an API-surface category). `next_page` is a pagination cursor string or `null`. Every entry has five fields: `type`, which is always `rate_limit`, plus `id`, `group`, `limits` and `models`. A 200 response with placeholder values looks like this:

```json
{
  "data": [
    {
      "id": "id",
      "group": {
        "id": "id",
        "display_name": "display_name",
        "type": "model_group"
      },
      "limits": [
        {
          "type": "type",
          "value": 0
        }
      ],
      "models": [
        "string"
      ],
      "type": "rate_limit"
    }
  ],
  "next_page": "next_page"
}
```

Type `models` as nullable, because it is `null` for any group that is not a `model_group`.